To pull an article's title, author and topics into JSON with Claude on Amazon Bedrock, a prompt can carry three parts: the task, the article wrapped in tags, and the structure to return.

```
Analyze the article below and extract key data. Then call the to_json tool.

<article_text>
{result["text"]}
</article_text>

When you call to_json, pass in the following structure:
{{
    "title": str # title of the article,
    "author": str # author of the article,
    "topics": List[str] # List of topics mentioned in the article
}}
```

Here `{result["text"]}` supplies the article's text. This is the sample prompt for flexible extraction in the course "Claude with Amazon Bedrock," written for the generic `to_json` tool, whose schema accepts any object.